**Argo CD sync and sandbox order at uninstall**

Argo CD, or any similar tool that manages a self-hosted Claude Managed Agents deployment on Kubernetes, must have its automated sync switched off permanently for an uninstall. The order of removal matters as well. The dispatcher, which gives each session its own sandbox pod, creates sandboxes that `helm uninstall` does not stop, and those sandboxes end up without network access. Remove the sandboxes first, and uninstall the `cma` and `cma-server` releases only after that.